Dmitri's agent fixes bugs in a Node project and reruns the test suite after each change. Approving the same test command over and over is tedious, yet he doesn't want to wave through every shell command the agent might think of. For now he has a wrapper script that answers yes when it spots the word "test".

The Claude Agent SDK lets him scope an individual tool with a permission rule. Instead of approving the whole `Bash` tool, which runs shell commands, scripts and git operations, he writes a rule that names the command in parentheses:

```text
"Bash(npm test)"
```

A rule like this auto-approves the specific command, so `npm test` runs without a prompt. Dmitri can drop the wrapper script, and the remaining shell calls are decided by his other permission settings, including the permission mode.